People who could not attend in London or missed the livestream could watch keynote and breakout session recordings, Anthropic said in its event recap of May 26, 2026. The same recap gave June 5–6 as the dates of the next stop and promised live streams of every Day 1 keynote and breakout session there. That next stop for Code w/ Claude was Tokyo.